**Q: Steps to reinstall the Claude app in one Slack workspace?**

You need to be a Slack workspace admin. For a single workspace running Claude Tag, Claude's Slack app:

1. Leave the existing app installed, since uninstalling deletes the workspace's Claude data.
2. Open Claude for Slack at https://claude.com/claude-for-slack and select **Add to Slack**.
3. Approve the consent screen that Slack shows.

Slack may display **Unapproved permissions requested** at that point instead of finishing. If it does, the install hasn't completed, and that message has to be resolved as its own problem. Once the install does finish, mention `@Claude` anywhere in the workspace to confirm that it reacts and replies.